The product designer on a remote-interview tool wants a small indicator that changes whenever captioning settings change: whether automatic captions are on, which language is in use, and whether translation is running. The developer she works with subscribes to the `caption-status` event of the Zoom Video SDK for Web, which reports caption status changes. The Zoom plugin for Claude documents five fields in its payload:

```javascript
client.on('caption-status', (payload) => {
  const {
    autoCaption,        // Auto-captioning enabled
    language,           // Caption language name
    lang,               // Language code
    sessionLanguage,    // Session's transcription language
    translationStarted, // Translation active
  } = payload;
});
```

Note the two similar names. In this event `language` is the caption language's name and `lang` is the language code. `sessionLanguage` gives the session's transcription language, and `translationStarted` says whether translation is active.